For a monthly report, a data analyst at a call center wants the company-wide figures on rejected incoming calls in Zoom Phone, and she also wants a way to clear old entries. She looks for a permission named after the account, and the naming surprises her. The partner-built Zoom plugin in anthropics/knowledge-work-plugins shows, in its granular OAuth scopes reference, that an account's inbound blocked statistics use scopes named for extensions.

"List an account's inbound blocked statistics" needs one of:

```
phone:read:list_extension_inbound_block_rules_stat:admin
phone:read:list_extension_inbound_block_rules_stat:master
```

"Delete an account's inbound blocked statistics" needs one of:

```
phone:delete:extension_inbound_block_rule_stat:admin
phone:delete:extension_inbound_block_rule_stat:master
```

Granular scopes are permission strings matched to individual endpoints, so the spelling matters. The listing scope has the plural `rules_stat` and a `list_` prefix, while the deletion scope has the singular `rule_stat`. Both are listed only as `:admin` or `:master`.